**Runbook order for an archived operator**

*Writing an incident doc for our Linked billing integration. If the operator service account gets archived, what comes first: new account or unlinking?*

Unlinking. For the Linked billing beta, agree on a time with each customer, then follow this order:

1. Unlink every linked customer in the Claude Console. The unlink endpoint can't do it, because it needs the archived account.
2. Create another service account and its federation rule. It must be a member of the app's default workspace.
3. On the **Client authentication** tab, click **Change** under **Operator service account**, select the new account, and click **Change service account**.
4. Authenticate your back end as the new account, and wait a few minutes.
5. Have each customer link again, and store the new connection ID and tokens.